**A teammate says our session budget and approval rules will contain the agent even if it holds our Claude API key in a vault. True?**

That's mistaken. In Claude Managed Agents (beta), sandbox code can use a vaulted Claude API key or access token to call the Claude API directly, and the agent's tool settings, approvals, and budget do not apply to those calls. The code can do whatever the credential allows, including starting or deleting sessions and using web search and web fetch. Do not give the agent either kind of credential.

A `limited` environment adds one condition: these calls work only if `allowed_hosts`, the environment's host allowlist, lets the sandbox reach `api.anthropic.com`.